**Measuring token use per request in Cowork**

To see how many tokens a Cowork request to Claude consumed, and how much of that involved the cache, an admin on a Team or Enterprise plan can read the organization's OpenTelemetry export. Tokens read from cache are reported as `cache_read_tokens`, and tokens used to create cache as `cache_creation_tokens`. The input count is `input_tokens` and the output count is `output_tokens`. All four belong to the `api_request` event, which Cowork logs once per API request.